Making an API key active through the Admin API can be done two ways, and a Claude Console organization treats both as a sensitive action (a request meant for a short-lived `org:admin` access token). One way posts `"status": "active"` to the key's own path, listed first below. The other calls the dedicated `enable` endpoint, listed second.

```
POST /v1/organizations/api_keys/{api_key_id}
POST /v1/organizations/api_keys/{api_key_id}/enable
```